**Runbook: closing a `/claude-api hillclimb` loop**

Use this once an eval hill-climb on a Claude-powered app has run its last round. "Baseline" is the starting version of the codebase. The "train split" holds the cases read while iterating, and the "test split" holds the cases used to judge the result.

**1. Restore the winner.** Set the codebase to whichever version scored best on test, even when that is not the most recent round.

**2. Get the headline number.** The procedure depends on how the cases were divided when the run was planned.

- *Train and test split:* report the test-score delta between baseline and winner. No new run is needed, because the per-round runs already produced both scores.
- *No split:* report the delta over the whole set and mark it **directional**.
- *Optional three-way split:* now is the time to run the held-back test slice. Run it on two versions only, baseline and winner.

**3. Rewrite `narrative.md` for the last time.** The final status table stays at the top, where it sat during the loop. Under it goes the executive summary in four parts:

```markdown
(final status table)

**Recommended change**
**Versus baseline**
**Why trust this**
**What else was tried**
```

**4. Regenerate `report.html`.** Do this after the `narrative.md` rewrite, with the full or lite builder, as in the earlier rounds. This is the file to send someone to when they want detail on an individual case.

**Check before handing back:** if the test delta is within noise of zero, meaning the confidence intervals overlap or a paired test over cases is not significant, state that plainly and recommend not merging.